**Q: My plan was to upload a stack of documents once, then queue a big batch job against them from the iPhone app. Does Claude's Apple package handle either half?**

Unfortunately it handles neither. Batch processing and the Files API are both unavailable in Claude for Foundation Models, the beta Swift package that makes Claude a server-side model inside Apple's Foundation Models framework. The package can only offer what Apple's provider protocol is able to express, and that protocol has no representation for batch jobs or for the Files API. What it does give you is the session-style API, such as `respond(to:)` and `streamResponse(to:)` on `LanguageModelSession`. For direct access to the Messages API, Anthropic points to its Client SDKs in other languages.